# Layout of the `code-quality` Example Plugin for Claude Code

The plugin-dev plugin in the GitHub repository anthropics/claude-plugins-official contains a skill called plugin-structure, which gives guidance on how Claude Code plugins are laid out. Among its example files is `examples/standard-plugin.md`, titled "Standard Plugin Example". It presents a sample plugin named `code-quality` to show a well-structured plugin that has commands, agents and skills.

Only one file in the example lives inside the `.claude-plugin/` directory: the manifest, `plugin.json`, which holds the plugin's metadata. Every other directory sits beside `.claude-plugin/` at the plugin root, and there are five of them: `commands/`, `agents/`, `skills/`, `hooks/` and `scripts/`.

Commands and agents follow a one-file-each pattern in Markdown. The `commands/` directory has `lint.md`, `test.md` and `review.md`. The `agents/` directory has `code-reviewer.md` and `test-generator.md`.

Skills take more room, because each one gets a subdirectory of its own containing a `SKILL.md` file and a folder of supporting material. The `code-standards` skill adds `references/style-guide.md`. The `testing-patterns` skill adds an `examples/` folder with two JavaScript files, `unit-test.js` and `integration-test.js`.

Scripts appear in two places. The hook configuration is `hooks/hooks.json`, and its script is stored beneath it at `hooks/scripts/validate-commit.sh`. A separate `scripts/` directory at the plugin root holds `run-linter.sh` and `generate-report.py`. A reader looking for the commit validation script therefore searches under `hooks/`, while the linter and report scripts are found in the top-level folder.